**Is the security side of MCP Apps settled, or should I expect sandboxing and permissions to keep evolving?**

Expect further work. In the MCP Apps Working Group charter (initial version 2026-05-21), one headline workstream is to formalize the security model and extend sandboxing and permissions. Its status is In Progress, its champion is @idosal (Ido Salomon, one of the group's leads), and no target date is stated.

MCP Apps is the official extension for interactive user interfaces over the Model Context Protocol. The security model that falls within the group's scope takes in the threat model, sandboxing, security policy, permissions, and auditability of UI-initiated actions.